A research computing engineer is asked to prepare a GPU server for a colleague's protein design session next week. He is unsure whether the software goes in ahead of time or during the session, and where it should live.

The Binder Gauntlet guide, part of Anthropic's `anthropics/life-sciences` repository, says to install the design and prediction tools before the session starts. The location depends on the route. On Route A, where Claude Code and the tools run on one GPU machine, they are installed on that machine. On Route B, where each GPU step is submitted as a batch job to a Kubernetes or Slurm cluster, they go into the container image that the jobs use.

Either way, he installs each tool from its own repository and checks its licence against his organisation's policy.